**Q: Building an MCP client. What must I do before and while opening a URL elicitation link?**

Model Context Protocol proposal SEP-1036 (created 2025-07-22, status Final) places four implementation requirements on clients that support URL mode elicitation, the mode in which a server directs the user to a URL in the browser. A client must:

1. Use secure browser contexts that prevent inspection of user inputs.
2. Validate URLs for protection against Server-Side Request Forgery (SSRF).
3. Obtain explicit user consent before opening a URL.
4. Clearly display the target domain.

Opening the link automatically, without the user's consent, would break the third rule. These are the requirements as accepted in SEP-1036, which doesn't track later changes, so verify them against the current MCP specification.